**Get Skill Usage: the meaning of "used"**

The Claude API's Get Skill Usage endpoint (`GET /v1/organizations/analytics/skills`, for Claude Enterprise organizations with a `read:analytics` API key) counts a skill as used only when it is explicitly activated. Activation means that the model invokes the skill, or the user invokes it with the skill's slash command, and the skill's instructions are read into context as part of that activation. Skills that are only installed or listed as available do not count. Neither do skills whose content reaches the context without an activation, whether preloaded, hook-injected or read as a plain file.